# `skills/` and `commands/` compared in `/plugin-dev:create-plugin`

A Claude Code plugin can define a slash command in two layouts: as a user-invoked skill at `skills/<name>/SKILL.md`, or as a markdown file in the legacy `commands/` directory. The `/plugin-dev:create-plugin` workflow command, part of the plugin-dev plugin, tells Claude to favor the first.

| | User-invoked skill | Legacy command |
|---|---|---|
| Intended use | New plugins | Maintaining an existing plugin that already uses `commands/` |
| plugin-dev skill loaded first | skill-development | command-development, only if the user explicitly requests this format |
| Frontmatter | `description`, `argument-hint`, `allowed-tools` | Clear description and argument-hint, with the minimal necessary allowed-tools |
| Instructions written | FOR Claude, not TO the user | FOR Claude, not TO the user |

Legacy command files are also expected to carry usage examples and tips.

The preference is visible as early as Phase 4, when the plugin directory is scaffolded. The bash template creates one directory per skill, each to contain a SKILL.md, and mentions `commands/` only in a comment:

```bash
mkdir -p plugin-name/.claude-plugin
mkdir -p plugin-name/skills/<skill-name>   # one dir per skill, each with a SKILL.md
mkdir -p plugin-name/agents                # if needed
mkdir -p plugin-name/hooks                 # if needed
# Note: plugin-name/commands/ is a legacy alternative to skills/ — prefer skills/
```

Phase 5, Component Implementation, repeats it. Claude loads a matching plugin-dev skill before it implements each kind of component: skill-development for skills, agent-development for agents, hook-development for hooks, mcp-integration for MCP (Model Context Protocol) and plugin-settings for settings. Of the six entries in that list, command-development is the one with a condition attached, which is the user's explicit request for the legacy format.